**How many revision cycles a Managed Agents outcome gets**

Three evaluate-then-revise cycles is the default allowance for an outcome in a Managed Agents session (beta, Claude API), and twenty is the most an outcome can have. When that evaluation budget runs out with the criteria still unmet, the `span.outcome_evaluation_end` event reports the result `max_iterations_reached` and no further evaluation runs. The number of cycles allowed before giving up is held in the `max_iterations` field of the outcome's `user.define_outcome` event.